"Don't generate paperwork for its own sake" is the rule for launches where the launch review already suffices. A fuller document is warranted in five cases: a structured answer would help a worried person outside legal; the feature touches AI, children, biometric or health matters under active regulatory attention; the general counsel or leadership wants more than one line on "what's the risk here"; the launch review hit something categorized "usually blocks"; or it found a novel pattern absent from the company's risk calibration table. These are the triggers for feature-risk-assessment, a skill in the `product-legal` plugin of Anthropic's `claude-for-legal` repository.